# Pairing session: a Claude Tag channel that won't go away

Two engineers are retiring a Slack channel managed by `anthropic_beta_claude_tag_slack_channel` in Anthropic's Terraform provider. Claude Tag's API is in beta, for Claude Enterprise organizations only.

**Noor:** I deleted the block, and the plan failed. Can I turn protection off and delete in one go?

**Theo:** No. The provider takes `deletion_protection` from state, so restore the block, apply `deletion_protection = false`, and delete afterward in a second apply.

**Noor:** Done. Now the API rejects the removal with `slack_channel_enabled`. We never set `enabled` on this channel.

**Theo:** That code means Claude is on there, and a channel can be on without storing the value itself. Read `settings.enabled` from the `anthropic_beta_claude_tag_slack_channel` data source with `include_inherited = true`, which gives the value after inheritance.

**Noor:** So I apply `enabled = false`, then retry the removal?

**Theo:** Yes. There is one exception: under a restricted compliance configuration, the API removes a channel even while Claude is on, and you shouldn't touch `enabled` first.

**Noor:** What if the retry gives a plain `400` with no error code?

**Theo:** Then the channel has a setting that stops the API from removing it, and switching Claude off changes nothing. We would stop managing the channel in Terraform and ask an organization owner to remove it in claude.ai.

**Noor:** And once the removal succeeds?

**Theo:** The channel's sessions and memory are gone with it, permanently.